A data engineer is connecting a shop whose platform does not track visitor numbers and whose email channel reports no revenue. Filling those fields with 0 would be the quickest way to finish.

The backends guide in Anthropic's commerce-agents repository rules that out: "Never return a stand-in zero." For a figure the platform cannot supply, the backend returns `None` and says why in a short note. In the business snapshot, traffic, conversion rate or average order value is `None` when the platform lacks it, and the note says which. A metric series that cannot be supplied comes back as an empty series with a note giving the reason. For a campaign, spend or revenue that the channel does not report is `None`. Her snapshot's traffic and her email campaign's revenue are therefore both `None`.